Dozens of times an hour, Grace reaches for the mouse to click between her code and Claude's chat. She builds data pipelines on a Windows laptop with VS Code connected to WSL, and she pairs with colleagues on Mac and Linux.

Two commands in the Claude Code VS Code extension replace the clicking. **Focus Input** toggles focus between the editor and Claude, and **Open in New Tab** opens a new conversation as an editor tab.

| Command | Mac | Windows | Linux |
| :- | :- | :- | :- |
| Focus Input | `Cmd+Esc` | `Alt+Y` | `Ctrl+Esc` |
| Open in New Tab | `Cmd+Shift+Esc` | `Shift+Alt+Y` | `Ctrl+Shift+Esc` |

On Windows, `Alt+Y` and `Shift+Alt+Y` require extension version 2.1.335 or later. Grace uses those Windows keys despite WSL, because they also apply when a VS Code window on Windows is connected to WSL, an SSH host or a dev container.